`public_repo` appears for only two of the four actions when scoping a GitHub token for Claude Managed Agents (beta): reading issues and creating issues. Each of those needs either `public_repo` or, for private repositories, `repo`. The other two actions, cloning a private repository and creating a pull request, both require `repo`. Grant the minimum the agent's work calls for, using a fine-grained personal access token rather than one with broad account access.